Follow-ups from an incident can be captured in the terminal with the Rootly plugin for Claude. To create an action item on a given incident, the user supplies the subcommand `add <incident> "<summary>"`. To see their own open action items, they use `list`, which is also the default subcommand. Both subcommands belong to the plugin's `action`, its tool for managing incident action items.